Imagine a developer hears that a first-party product keeps its cache through some change and assumes that a Claude API integration will do the same. The assumption is unsafe, because API traffic follows a different serving path and such reports do not transfer. The way to settle the matter is to test the claim from the API side and observe what happens to the cache. That test is an API-side probe.